**I'm new to this. My understanding is that I need some kind of key first, and then I just type requests to the Greptile plugin in plain English. Have I got that right?**

You have. Using the plugin for Greptile, the AI code review agent for GitHub and GitLab, starts with setting up your Greptile API key. After that, you use natural-language prompts in Claude Code. The plugin's claude.com marketplace listing suggests these four:

- "list my open pull requests"
- "show me the Greptile review for PR #42"
- "search for comments about error handling"
- "trigger a new code review on my current branch"

In the second prompt, PR stands for pull request, and #42 is the example's pull request number.